`Anthropic()`, the client constructor in the Python SDK, reaches a self-hosted Claude Managed Agents server with no arguments once two environment variables are set. The SDK takes the server address from `ANTHROPIC_BASE_URL` and the key from `ANTHROPIC_API_KEY`, and the `ant` CLI does the same.

```python
from anthropic import Anthropic

client = Anthropic()
```

Set the variables in a terminal that you reserve for this server. Claude Code and `docker compose` read those variables too, so don't run either of them there.